**Where to put Claude Code when several machines share an NFS home**

With one NFS home directory mounted on several machines, anything installed under that home is on shared storage. Two common Claude Code locations fall there: `~/.local/share/claude/versions/`, which the native installer uses by default, and a per-user npm prefix. A running session crashes if its executable becomes unreadable, so the location matters. One remedy is to install on local disk, putting the binary on every machine's local filesystem through your own deployment tooling or a Linux package manager.